Testing a podcast show-notes agent, a developer notices that it reads and writes files and runs shell commands without ever stopping to check with anyone, although he configured nothing about approvals.

He is seeing a default of Claude Managed Agents. A permission policy decides whether a tool's calls need approval, and `always_allow` executes the tool automatically. It is the default for the prebuilt agent toolset (`agent_toolset_20260401`) and for custom tools, which are the tools your own application runs. For a custom tool, `always_allow` means the call goes to your application marked `allow`, and the application then executes it.

Stated explicitly, the toolset default is:

```json
{
  "type": "agent_toolset_20260401",
  "default_config": { "permission_policy": { "type": "always_allow" } }
}
```

To change the behavior, he sets `always_ask` to wait for approval, or `auto`, the recommended policy for the agent toolset, to have the server evaluate each call.